Lena writes automation scripts for an accounting office and knows exactly which models she would accept if her main one fails in Claude Code: Sonnet 5 first, and Haiku 5.5 after that. Until now that order lived on a sticky note.

She can record it in the `fallbackModel` setting, an array of model aliases or IDs that Claude Code tries in order when the primary model is overloaded or unavailable. It is unset by default and can go in any settings file.

```json
{
  "fallbackModel": ["claude-sonnet-5", "claude-haiku-5-5"]
}
```

An entry of `"default"` is also valid and expands to the default model. When Lena wants different backups for a single session, she uses the `--fallback-model` flag, which takes precedence over the setting for that session.